# How to change an agent's configuration for one Amazon Bedrock session

Claude Managed Agents on Amazon Bedrock (beta) lets you adjust an agent for a single session while the stored agent resource stays as it is.

1. In the body of `POST /anthropic/v1/sessions`, send `agent` as an object with `"type": "agent_with_overrides"` and the agent's `id`. Add `version` to base the session on a particular agent version. Without it, or with null, the latest version applies.
2. Include only the fields you want to replace: `mcp_servers`, `model`, `skills`, `system` or `tools`.
3. Write each list out in full. `mcp_servers` (up to 20), `skills` (skills folders, up to 20) and `tools` (up to 256) are replaced wholesale by the array you send. An empty array or null clears the list, and omitting the field keeps the agent's own.
4. Keep `system` within 100,000 characters. Null removes the agent's system prompt, while omitting the field preserves it.
5. Give `model` as an inference profile ID, either as a string or as `id` in an object. The prefix, such as `us.`, `eu.` or `global.`, determines where the model runs. A Claude model name (`claude-sonnet-5-5`), an ID lacking the geography prefix (`anthropic.claude-sonnet-5-5`) and an inference profile ARN are all refused with a 400 error.
6. Leave `web_fetch` and `web_search` out of the tools' `configs`. Amazon Bedrock supports neither, and an entry naming one produces a 400 error.

```json
{
  "agent": {
    "type": "agent_with_overrides",
    "id": "<agent-id>",
    "model": "us.anthropic.claude-sonnet-5-5",
    "system": "Answer in short paragraphs.",
    "mcp_servers": []
  },
  "environment_id": "<sandbox-arn>"
}
```

This session runs with no MCP servers and retains the agent's skills and tools.